Augmentation and automation are the two ways of using AI that the AI Fluency Framework sets apart. Augmentation means working with AI so that it adds to your work. Automation means having AI do the work for you. As taught in Claude Academy's AI Fluency for Students course, the framework puts its emphasis on augmentation and holds that it is more valuable than automation in a learning context.